One developer maintains both halves of a dog-walking marketplace: a simple top-to-bottom Python script that drafts walker bios, and a matching service written with coroutines. He assumes the second will need a separate library to talk to Claude.

Both clients live in the same `anthropic` package, the Anthropic Python SDK. `Anthropic` is the synchronous class and suits the script; `AsyncAnthropic` is the asynchronous one and suits the service. Each sends a request through `client.messages.create(...)` with `model`, `max_tokens` and `messages`. The async call differs in being awaited inside an `async def` function, which a standalone program starts with `asyncio.run(main())`.

```python
import asyncio
from anthropic import AsyncAnthropic

client = AsyncAnthropic()


async def main() -> None:
    message = await client.messages.create(
        max_tokens=1024,
        messages=[{"role": "user", "content": "Write a friendly walker bio."}],
        model="claude-opus-5-6",
    )
    print(message.content)


asyncio.run(main())
```